A React component that embeds a Zoom meeting can track whether the user is in that meeting with an `isJoined` state value. Two connection states drive it: when `payload.state === 'Connected'` the code calls `setIsJoined(true)`, and when `payload.state === 'Closed'` it calls `setIsJoined(false)`. Both checks sit in one handler registered for the `connection-change` event, as the Component View skill of the Zoom plugin demonstrates for Zoom Meeting SDK Web.

```tsx
const [isJoined, setIsJoined] = useState(false);

const handleConnectionChange = (payload: any) => {
  if (payload.state === 'Connected') {
    setIsJoined(true);
  } else if (payload.state === 'Closed') {
    setIsJoined(false);
  }
};

clientRef.current.on('connection-change', handleConnectionChange);
```